**`telemetryDestinations.workspaces.add` and `.remove`**

`client.organization.telemetryDestinations.workspaces.add(workspaceID, { ...params })` in the Anthropic TypeScript SDK adds a workspace to a telemetry destination. It sends POST /v1/organizations/telemetry_destinations/{destination_id}/workspaces/{workspace_id} and returns a `TelemetryDestinationWorkspace`. The counterpart `remove(workspaceID, { ...params })` sends DELETE to the same path and returns a `DeletedTelemetryDestinationWorkspace`. For both methods the first argument is the workspace ID, not the destination ID.

```ts
await client.organization.telemetryDestinations.workspaces.add(workspaceID, { ...params });    // TelemetryDestinationWorkspace
await client.organization.telemetryDestinations.workspaces.remove(workspaceID, { ...params }); // DeletedTelemetryDestinationWorkspace
```